Covering a software company with four main offerings, an associate finds that her write-ups wander: one dwells on features, another on price, and none can be compared with the rest. The initiation report template in Anthropic's initiating-coverage skill (anthropics/financial-services repository) asks for the same five fields for each major product:

```
[Product Name]

Description:
[What it does, key features]

Target Customers:
[Who uses it, use cases]

Pricing Model:
[How it's priced, typical contract values]

Competitive Positioning:
[How it compares to alternatives]

Traction:
[Customers, revenue, growth metrics]
```

These entries form the Product Portfolio within Core Technology/Products. A Technology Overview describing the core technology or platform comes before them, and a Product Roadmap of future products and features in development comes after. The associate fills in the block four times, once per offering.